A freelance developer named Tomás does most of his coding conversations in Claude Desktop. He would like security analysis of his code to be available in that same application, so that checking for vulnerabilities is part of the place where he already works.

The Black Duck Security Scanner plugin in the Claude marketplace addresses this. According to its listing, Black Duck MCP, which the plugin offers, "brings Signal's AI-powered security analysis directly into Claude Desktop." Signal here means Black Duck Signal, the AI-powered vulnerability scanning that the plugin draws on. Tomás adds the plugin with the "Add to Claude" button on its marketplace page. The analysis becomes available inside Claude Desktop, although the processing itself is remote: the listing notes that scanned source content is transmitted to Black Duck's remote analysis endpoint.